`grading.json`, the file holding a test run's grading results in Anthropic's skill-creator skill (claude-plugins-official repository), has a strict naming rule. Its expectations array must use the fields `text`, `passed` and `evidence`. The skill rules out `name`/`met`/`details` and any other variants. The reason it gives is that the eval viewer, where the user reviews results, depends on these exact field names.